After a move to `computer_toolset_20260801` on Claude Sonnet 5.6, a computer use request can still fail with a 400 error because of a leftover beta header. Check for `fine-grained-tool-streaming-2025-05-14`, which is rejected in combination with the toolset, and take it out. The streaming behavior is then requested tool by tool: each user-defined tool that depends on it should carry `eager_input_streaming: true` in its definition.